An edit to this agent's system prompt has been merged, and the developer wants to try the new version:

```markdown
---
name: Summarizer
model: claude-opus-5-6
---

You are a helpful assistant that writes concise summaries.
```

The file is `agents/summarizer.md`, with configuration in the frontmatter and the system prompt in the body. Running `ant apply agents/summarizer.md` again (`ant` CLI 1.30.0 or later) shows an update in the plan and, once approved, brings the Claude API resource in line with the file. Getting the updated agent to actually run takes one more step: starting a Claude Managed Agents session for it.